"Introduction to Claude Skills" is a Claude Cookbook tutorial published on October 14, 2025. It teaches developers to use Claude's Skills feature for three kinds of work: creating professional documents, analyzing data and automating business workflows. Skills are packages of instructions, executable code and resources that give Claude specialized capabilities, and the tutorial applies them to Excel, PowerPoint and PDF generation, with a quick start for each format. The same Skills power Claude's file creation capabilities in Claude.ai, where Claude can create and edit documents directly.